**My reading of "outbound-only" is that a Claude Platform MCP tunnel just pushes data from my servers out to Anthropic and nothing comes in. Have I got that right?**

No. The term describes who opens the connection, and it doesn't describe the requests carried on it. An MCP tunnel (research preview on Claude Platform) has two directions that point opposite ways. The connection goes outward: cloudflared, the connector in your network, dials the tunnel edge on port 7844, with no inbound port opened. The requests go inward: once that connection is up, MCP requests travel from Anthropic toward your network, through cloudflared to the proxy (Anthropic's routing component), and then to the upstream MCP server that you run privately.